**How MCP server URLs are compared in a token request**

When a Claude connector's authorization server compares MCP server URLs, only three differences are overlooked: a trailing slash, upper or lower case in the host, and a default port. Beyond those, a full match is needed in two places. Each entry in the assertion's `resource` claim has to equal a `resource` that one of the developer's servers publishes, and staging counts. The RFC 8707 `resource` parameter has to equal a server from that claim, or any server of the developer's when the claim is absent. This is the Resource check of Enterprise Managed Auth, on Claude Team and Enterprise plans.